**Is every Claude model on Google's Agent Platform still limited to 200k tokens of context? That's the number in my old notes.**

Your notes are only right for some models. On Claude Models on Google Cloud (Google managed), the context window is 1M tokens for Claude 4.6 and later models, such as Claude Sonnet 4.6 or Claude Opus 5.6, and for Claude Mythos Preview. The remaining Claude models, Claude Haiku 4.5 among them, have a 200k-token window.

Tokens aren't the only ceiling, though. Agent Platform caps the request payload at 30 MB. A request packed with large documents or many images might reach that size while it still has room left under the token limit, so watch both numbers.